Contingency is the way most plaintiff law firms take cases, as described in Anthropic's case study on Eve Legal, an AI platform for such firms. A firm working on contingency has no retainer and gets paid only when a case settles. Every hour spent on manual casework is therefore an hour that the firm absorbs itself until there is an outcome. The case study says that this labor puts a hard ceiling on how many cases a firm can take, and that cases which don't justify the hours often go unrepresented.